**SNOMED CT Terminology and ECL**

The SNOMED CT Terminology connector for Claude can expand value sets using Expression Constraint Language, abbreviated ECL. Value set expansion is one of the connector's uses, alongside looking up concepts, validating codes, testing subsumption and navigating the hierarchy of SNOMED CT, the clinical terminology owned by SNOMED International. As with everything the connector does, expansion is read-only.